**The five-step lifecycle of a plugin's MCP server**

The mcp-integration skill of the plugin-dev plugin lays out the lifecycle of a Model Context Protocol (MCP) server bundled with a Claude Code plugin in five steps:

1. The plugin loads.
2. The MCP configuration is parsed.
3. The server process is started for a stdio (local process) server, or a connection is established for an SSE (Server-Sent Events), HTTP or WS (WebSocket) server.
4. Tools are discovered and registered.
5. The tools become available under names of the form `mcp__plugin_...__...`.